A birdwatching app's developer has three values from a decoded Microsoft Entra token (`aud`, `oid` and `tid`) and is about to list them all at the same level in her Claude API access configuration. A federation rule, the Workload Identity Federation record that decides which tokens are accepted, nests them differently:

```json
"match": {
  "audience": "<APP_ID>",
  "claims": {
    "oid": "9f8e7d6c-1a2b-3c4d-5e6f-...",
    "tid": "<TENANT_ID>"
  }
}
```

`audience` is a direct child of `match`. Inside `match.claims` go `oid`, the Azure managed identity's object ID, and `tid`, the tenant ID. With v2.0 tokens, `audience` is the client ID GUID of the app registration representing the Claude API audience. She should copy it exactly from the token's `aud` claim, since the two must be equal. If the token's `ver` is `1.0`, claim names and values differ.